**Q: Odd one. Claude apps gateway came up fine on EKS and its secrets mounted, but after we rotated a secret in Secrets Manager the pods never got the new value. I had trimmed the policy down to `GetSecretValue`, since reading is all it does. What did I miss?**

The trimmed policy is the cause. When the gateway pods mount secrets through the Secrets Store CSI driver's AWS provider, the provider needs two actions: `GetSecretValue` and `DescribeSecret`. It calls `DescribeSecret` when it reconciles rotated secrets. A grant of `GetSecretValue` alone is enough for the mount on the first deploy, which is why everything looked healthy, but rotations stop being picked up.

Restore `DescribeSecret` in the `claude-gateway-secrets-read` policy attached to the gateway service account's role so that it grants both actions.